An open order stays in scope until it closes, even after a join is narrowed to the overlapping dates: open `sales_orders` lines and open `production_work_orders` are retained by status, including a line that has a promised date but no order date. Once shipped or closed, a commitment becomes activity and is judged by its ship or close date. Activity rows in `production_output`, `downtime_events`, `inspection_results`, `plan` and `operation_actuals` that fall outside the overlap are labelled Class 7. These rules appear under "Date windows by entity" in `join-keys.md`, from the Claude for Manufacturing `data-consolidate` skill.